**Fields of a custom tool definition**

A `type: "custom"` tool for Claude Managed Agents, which the API client runs, needs three more fields. `name` is unique and has 1 to 128 letters, digits, underscores or hyphens (`^[a-zA-Z0-9_-]{1,128}$`). `description` cannot be empty and is shown to the agent to help it decide when to use the tool. `input_schema` is a JSON Schema with `type: "object"` plus optional `properties` and `required`. Send it to the beta Create Agent endpoint with `managed-agents-2026-04-01`.

```json
{
  "type": "custom",
  "name": "lookup_order",
  "description": "Look up an order by its ID.",
  "input_schema": {
    "type": "object",
    "properties": {"order_id": {"type": "string"}},
    "required": ["order_id"]
  }
}
```